# Worked example: reading one Claude Managed Agents session

A developer uses Claude Managed Agents (beta) to fix a failing build. The agent has the prebuilt tools and one MCP server for an issue tracker. These are the events of interest.

1. The developer sends `user.message` with a text request and a screenshot of the failure. The event accepts text, image, or document content. A goal for the agent to work toward could also be set with `user.define_outcome`.
2. The agent runs the tests with bash. Bash is a prebuilt tool, so the call is `agent.tool_use` and its output is `agent.tool_result`.
3. The agent calls the tracker, which produces `agent.mcp_tool_use`. Like the bash call, it carries `evaluated_permission` and usually `evaluation`, which show how the call was evaluated.
4. A permission policy requires confirmation for the tracker call. The application approves it with `user.tool_confirmation`, the event that also approves or denies agent and custom tool calls. The result is reported in `agent.mcp_tool_result`.
5. While the agent is working, the developer submits a session update that changes one field. The resulting `session.updated` event contains that field alone, and the change applies on the next turn.
6. The agent starts editing the wrong directory, so the developer sends `user.interrupt`. The agent stops. Had a workflow run been in progress, the interrupt would not have ended it.

To see what the work has consumed, the developer reads `session.usage`. It is a snapshot of cumulative usage and tracked list cost, and it includes the budget when the session has one.